**A colleague keeps mentioning "3P" whenever we talk about Claude Desktop, and I've been nodding along. What does it actually mean?**

3P is short for third-party. Claude Desktop on third-party (3P) is a way of running Claude Desktop that routes model inference through a provider your organization configures. As an example of what that choice looks like, Anthropic's changelog announced two new providers for 3P organizations on December 10, 2026: Claude Platform on AWS and Claude Models on Google Cloud (Anthropic managed). An organization picks the first by setting `inferenceProvider` to `anthropicAws` and the second by setting it to `anthropicGoogleCloud`. Those two providers are available starting in Claude Desktop version 19.9903.0.